# Pre-send checklist: the follow-up message after a mixed tool turn

A mixed turn in the Claude API is one where Claude calls a server tool (run by the API, such as `web_fetch`) together with a client tool (run by your code). If the response holds a `server_tool_use` block with no result block beside it, that call is unfinished and its result comes in a later response. Check these points before sending the request that continues the turn.

- [ ] **The `tools` array is unchanged.** The waiting server tool must still be defined.
- [ ] **Every client `tool_use` ID has a `tool_result`.** A partial set of answers is rejected, and so is a message with no results.
- [ ] **Nothing precedes the results.** Leading content fails the same way. All three mistakes are caught early, by the client tool error:

```text
`tool_use` ids were found without `tool_result` blocks immediately after: toolu_01PjgRJLbXrXEMZwDNYLnBqk. Each `tool_use` block must have a corresponding `tool_result` block in the next message.
```

- [ ] **Nothing follows the results.** A trailing block, text for example, tells the API that the assistant turn is over. When Claude called the server tool directly, its call is left unresolved and the request returns a 400 `invalid_request_error`:

```text
`web_fetch` tool use with id `srvtoolu_01HxbWnMRmbWyMfUtJKC45rA` was found without a corresponding `web_fetch_tool_result` block
```

- [ ] **New instructions are held back.** Anything else Claude should read goes in its own user message once the turn has completed.

A message that passes looks like this:

```json
{
  "role": "user",
  "content": [
    {
      "type": "tool_result",
      "tool_use_id": "toolu_01PjgRJLbXrXEMZwDNYLnBqk",
      "content": "Linux demo-host 6.8.0-52-generic x86_64 GNU/Linux"
    }
  ]
}
```